`mode_on=True` is the default when you construct a `ModeAgent`, the agent class in the Claude API's Python orchestration mode example. The setting makes fan-out to parallel subagents the default for substantive tasks: `claude-opus-5-6` is expected to call the Workflow tool without being asked. It does not turn every message into a fan-out. The mode reminder, sent as a mid-conversation system message on models and platforms that support those, instructs the model to handle trivial or conversational requests solo.